Code that counts how many claude.ai Security posture controls passed or failed has four result values to handle: `passed`, `failed`, `not_attested` and `descriptive`. In the response of the Compliance API's Security posture results endpoint, that value sits in the field named `rating`. To label each counted control, the same response supplies `display_name`, and to tell controls apart it supplies `id`. All three accompany every control that the endpoint lists.